Someone using Claude as an individual who wants to ask about compounds, targets, and bioactivity values for drug discovery can set up access from the settings. The place to go is Settings > Connectors, where the user locates the entry named "ChEMBL" and then clicks "Connect". That is the whole individual setup for the ChEMBL connector, Claude's link to the ChEMBL database maintained by EMBL-EBI.